`BetaInputTokensTrigger` is the trigger type for context editing, a beta feature of the Claude API, in the Java SDK. It is built separately as its own object and then passed to the builder of the edit, such as a `BetaClearToolUses20250919Edit`. The edit builder offers no direct `.inputTokensTrigger(N)` shortcut. Running `javap` on the edit and trigger classes shows the exact setter names.